**Keeping an organization on one Claude Code effort level**

An admin who wants all Claude Code users in an organization to work at the same effort level can enforce that choice centrally. As of the Dec 8, 2026 entry in Anthropic's Claude changelog, admins are able to fix a single level for the whole organization, and that level then applies to everyone. The mechanism is Claude Code's managed settings, and the capability is the organization-wide lock on effort level.